Every call that continues a threaded Claude API conversation depends on the previous response's ID. For that reason the fair latency test runs complete conversations from start to finish, either through an eval or with timers in the application itself. One version uses the message thread and the other does not, and both have prompt caching enabled, so the comparison shows what the thread adds on top of caching.